Tomás leads a team of four engineers and has been asked to pick a coding assistant. His checklist is short. The tool has to work with the project's files, run things, look information up online, and leave room to plug in the services the team depends on.

Claude Code, Anthropic's terminal-based coding assistant, comes with a capability for each line of that list:

- **File operations:** it searches, reads and edits files in the project.
- **Terminal access:** it runs commands straight from the conversation.
- **Web access:** it searches documentation, fetches code examples and more.
- **MCP server support:** it gains extra tools when an MCP server is connected.

The fourth item covers the last requirement, since connecting MCP servers brings in specialized tools for databases, APIs or other services. Tomás can try all four by installing Claude Code and running `claude`.